**A new shortcut that never shows up, then ignores its input**

A computer science student saves her first custom prompt for Claude Code and cannot find it anywhere. The troubleshooting list in the plugin-dev plugin's command-development skill covers a slash command that does not appear. She should check that the file is in the correct directory (such as `.claude/commands/` for a project or `~/.claude/commands/` for personal use), verify that the `.md` extension is present, ensure the file is valid Markdown, and restart Claude Code.

Once it appears, the values she types after it are not filled in. For arguments that don't work, the skill lists three checks: verify the `$1`, `$2` syntax, check that `argument-hint` matches how the command is used, and ensure there are no extra spaces. A matching hint and body look like this:

```markdown
---
argument-hint: [pr-number] [priority] [assignee]
---

Review pull request #$1 with priority level $2.
After review, assign to $3 for follow-up.
```